**Claude Design, Claude Slides and Claude Docs under the BAA**

Claude Design, Claude Slides and Claude Docs are beta features, and none of the three is covered under Anthropic's Business Associate Agreement (BAA). The exclusion holds for a Claude Enterprise organization whose Primary Owner has activated HIPAA compliance and accepted the BAA. Their status contrasts with core chat features of Claude Enterprise such as Chat, Voice, Web search and Research, which are eligible under the agreement.